Two backend services share the work of a warehouse inventory chatbot, and turns handed from one to the other keep returning `previous_message_not_found`. The on-call engineer suspects the services run in different workspaces. That would explain it, because cache diagnostics, the Messages API feature that compares a request with the one given in `diagnostics.previous_message_id`, needs both requests to come from the same organization and workspace.

The check depends on the platform. On the Claude API, she compares the `anthropic-workspace-id` response header on the two responses. On Claude Models on Google Cloud (Anthropic managed), she compares the workspace ID that appears in the two request URLs. A mismatch confirms the suspicion. If the values match, the other typical causes are a previous request that omitted the `diagnostics` object or too much time between the turns.